# Design Note: Install Policy for MCP Servers on Team Workstations

## Context

Team members add Model Context Protocol (MCP) servers to the clients on their own laptops. A locally launched server runs with the user's privileges, so this note sets defaults for what gets installed.

## Decisions

**Remote first.** If a server needs none of a user's files, local tools, or local network, we use its remote version and do not install it. Over Streamable HTTP, the server runs no code on the workstation, it uses the protocol's authorization flow so no token sits in a local config file, and patches are applied in one place. We accept that the protocol threat model, covering matters such as OAuth flows and token handling, then governs that server in place of the local-machine model.

**A registry listing is not approval.** We considered allowing anything from Docker Hub, ghcr.io, npm, PyPI, or NuGet and rejected it, because those registries host nearly anything. A popular or well-named package may still be unsafe or outdated. Curated MCP catalogs help, although their vetting is best-effort by their own description and leaves us accountable for what we run.

**Default under doubt.** A user who is unsure about a server's provenance installs it only when its source code is readable and its publisher identifiable, and pins the exact version.

## Optional Stronger Checks

Where we want more assurance, we verify signatures and attestations instead of noting that they exist, using Sigstore tooling or the registry's attestation verification, for example. We also generate an SBOM (software bill of materials) from the artifact ourselves, with Syft or Trivy for example. Some registries and runtimes verify signatures at launch time, which turns a one-time check into a standing one.